**What the status numbers 0, 1, 2 and 10 mean for Zoom live transcription**

A status of 10 means live transcription is connecting in the Windows Zoom Meeting SDK, while 0 means it is not running, 1 means it is running and 2 means the user is subscribed. The numbering jumps from 2 to 10 in the four values shown by the Zoom plugin's captions guide (anthropics/knowledge-work-plugins). These states make up the enum `SDKLiveTranscriptionStatus`.

```cpp
enum SDKLiveTranscriptionStatus {
    SDK_LiveTranscription_Status_Stop = 0,
    SDK_LiveTranscription_Status_Start = 1,
    SDK_LiveTranscription_Status_User_Sub = 2,
    SDK_LiveTranscription_Status_Connecting = 10
};
```